**`limit`, `order` and `page`** control pagination on the Claude Compliance API's local session messages endpoint. `limit` sets the maximum number of results: the default is 100, the minimum 1 and the maximum 1000. `order` accepts `asc` (oldest-first, the default) or `desc`. `page` takes the token from a previous response's `next_page` field. Clients should treat that token as an opaque string and not parse or interpret it, because its format may change without notice.

```
GET /v1/compliance/apps/sessions/local/{local_session_id}/messages?limit=1000&order=asc
```